Picture a session on a self-hosted Claude Managed Agents server with five busy subagent threads and twenty idle ones. Under the default, its agent can't start a new subagent, since all 25 count until they are archived or terminated. Had some of them been agents of workflow runs, those would not have counted. The setting in play is `limits.max_live_subagent_threads` (`CMA_LIMITS__MAX_LIVE_SUBAGENT_THREADS`), which can be set as low as `1` or as high as `4000`.